A genealogy website wants Claude to convert members' old family-tree files, and its Go deployment tool has to set up the assistant's cloud workspace by itself when a new staging stack comes up.

Claude Managed Agents calls that resource an environment. The Go SDK creates one with `client.Beta.Environments.New`, given a name and a config whose `OfCloud` variant selects the cloud type:

```go
environment, err := client.Beta.Environments.New(ctx, anthropic.BetaEnvironmentNewParams{
    Name: "tree-import-staging",
    Config: anthropic.BetaEnvironmentNewParamsConfigUnion{
        OfCloud: &anthropic.BetaCloudConfigParams{
            Networking: anthropic.BetaCloudConfigParamsNetworkingUnion{
                OfLimited: &anthropic.BetaLimitedNetworkParams{
                    AllowPackageManagers: anthropic.Bool(true),
                    AllowMCPServers:      anthropic.Bool(true),
                },
            },
        },
    },
})
if err != nil {
    panic(err)
}
fmt.Println(environment.ID) // env_...
```

The call returns the environment and an error, and the ID has the form `env_...`. In-code creation suits programmatic provisioning like this; otherwise, version-controlled files synced with `ant apply` are recommended.